**Q: Money Forward's engineers already had AI coding tools before Claude Code. I assume the only complaint was that those tools didn't support their editors. Is that right?**

No, the problem went deeper than IDE (integrated development environment) compatibility. According to Anthropic's case study on Money Forward, the Japanese financial software company, the earlier tools hit a wall when the team needed to migrate code. Those tools only understood single projects within one IDE. Claude Code, by contrast, understood and navigated the full context across languages and repositories. The difference that the case study highlights is how much of the code each tool could take in during a migration: one project at a time for the earlier tools, and several languages and repositories for Claude Code.